**From bars on a chart to something you can say aloud**

Stacked bars show the shape of each budget future, but a board needs a sentence. An executive director preparing for a meeting can stay in the Claude chat where the scenario comparison was drawn and ask for a translation of each scenario into what they would actually say. The result is a talking-points version with a single line for every scenario, focused on the tradeoff involved instead of the figures.